Restrictions placed on an agent's tools can disappear through an incomplete update in the Claude Managed Agents beta. Take a session whose web tools are disabled and whose permission policy differs from `always_allow`. A developer rebuilds the tool list by hand, sends it to `sessions.update()`, and leaves out the existing settings. The web tools are then enabled again and the policy is `always_allow`. Preventing this means carrying three things into the replacement `tools` array: the toolset's `default_config`, its `configs`, and the `permission_policy` on each custom tool.